# Configuration Review: A Change Request for Third-Party Claude Desktop

An administrator of a third-party (3P) Claude Desktop deployment submitted this plan for managed configuration. It is a list of intentions, not a file format.

```text
1. Keep the existing toolPolicy key "outlook_*" with allow
2. Grant Microsoft 365 write scopes
3. microsoftAuthBroker: disabled
4. Use envHelper and envHelperTtlSec in managedMcpServers
5. Use disableFeatureDiscovery
```

**Item 1: needs a second look.** Version 1.20186.0 (2026-07-09) added `*` wildcard matching to managed MCP `toolPolicy` keys. This partial wildcard took effect at that point even though nobody edited it, and an `allow` wildcard pre-approves every tool it matches. Exact keys and the standalone `"*"` behave as they did before, so exact keys remain the way to approve individual tools.

**Item 2: review together with item 1.** Since v1.19367.0 (2026-07-07), administrators can grant scopes to send mail, edit calendars and files, send Teams chat, and handle mailbox settings. List the tools that `"outlook_*"` matches before granting them.

**Item 3: correct if browser sign-in is the goal.** Also from v1.19367.0, the `disabled` value forces browser-based Microsoft 365 sign-in in place of the native Company Portal or Windows account broker.

**Item 4: check the server type and version.** These subfields arrived in v1.21459.0 (2026-07-14) and let a managed stdio server load environment variables from a helper executable. The administrator has to provide that executable.

**Item 5: approved.** Added in v1.21459.0, this key hides unprompted announcements such as new-feature tips and the "What's new" nudge after an update. Users can still open release notes from the menu.